On her Mac, Yuki runs a development server on localhost and wants the tests that Claude Code runs inside its sandbox to reach it. A Node script in the same project also fails to fetch from a host she has already allowed.

Claude Code 2.1.352 addressed both. It added the setting `sandbox.network.allowLocalPorts`, which lets sandboxed commands on macOS connect to specific localhost ports, so Yuki can open just her server's port.

The release also improved Node's `fetch` and `https` in the sandbox on macOS and Linux. When they can't reach an allowed host, Claude is told to retry with this variable:

```
NODE_USE_ENV_PROXY=1
```

Sandbox auto-allow now accepts that variable. Note the different scopes: the local-port setting is for macOS, while the Node improvement applies to both macOS and Linux.